An immunologist working on a target other than PD-L1 wants to test whether her scoring pipeline separates real binders from impostors. She needs to know which sequences to collect.

The Binder Gauntlet back-tests page (binder-gauntlet/backtests.md) gives the list for repeating its control test on a new target. She gathers the target's natural partner from a deposited complex, any public engineered binder, and known binders in whatever formats exist. She adds a shuffled sequence, two or three unrelated folded proteins of similar size, and same-format binders of *other* targets as decoys. Together these probe whether the screen recognises known binders and rejects proteins that do not bind.

Antibodies are made single-chain the same way as on the page, and she labels them as her own construction.